`docker-memory/`, the claude-quickstarts self-hosted sandbox demo with a Managed Agents memory store, has a test for persistence. After the first container exits, create a second session that asks the agent what it remembers, then confirm the recall in the session's events. The store's contents can also be checked on the server side, with `$store` read from `claude-lock.json` as the demo's README shows:

```
ant beta:sessions:events list --session-id ...
ant beta:memory-stores:memories list --memory-store-id "$store" --view full
```